Two engineers at a research firm have different wishes for their agent sandboxes. Marcus wants many analysts working on one large set of filings in place, and Ines wants each sandbox limited to approved paths and network routes.

The `self-hosted-sandboxes/` quickstart for Claude Managed Agents, in Anthropic's claude-quickstarts repository, normally starts a Docker container per session, and two variants replace those containers. For Marcus, `archil/` uses Archil persistent sandboxes that all mount one SEC EDGAR disk, so parallel analyst sessions work on 70 GB of filings in place. For Ines, `openshell/` uses NVIDIA OpenShell sandboxes, each confined by a `policy.yaml` to a filesystem allowlist and six routes on `api.anthropic.com`. The `openshell/` variant is all CLI. It pipes the per-session token to `ant beta:worker run` over stdin, so the environment key, which the host uses to poll for work, stays on the host.